**Worked example: an officer appointment through the written-consent skill**

Suppose a corporate secretary with a connected consents repository asks the `written-consent` skill, part of the corporate-legal plugin in Anthropic's claude-for-legal repository, to prepare an officer appointment. The skill drafts unanimous written consents, which let a board or committee act without a meeting.

*Intake.* Following Step 1, Claude is to collect a one-sentence description of the action, the supporting detail (here the officer's name), the effective date, whether the full board or a specific committee signs, and whether any director has a conflict. An equity grant would instead call for its amount and price, and a contract approval for its counterparty and value.

*Classification.* Officer appointments and removals are routine. The same class covers option, RSU and restricted stock grants to existing plan participants; bank account authorizations or signatory updates; contracts below a material threshold; annual authorizations such as tax matters and benefits plans; arm's-length intercompany loan or services agreements; and changes of registered agent or registered office.

*Search.* Step 2 has Claude query the repository by action-type keyword, in this case "officer appointment". Normally the most recent match is returned. If several close matches exist, the secretary sees a list in this form:

> I found [N] prior consents that look like this:
>
> 1. [Consent title / description] — [Date]
> 2. [Consent title / description] — [Date]
>
> Which one is closest to what you need? Or should I use the most recent?

*Extraction.* From the chosen consent, Claude is to pull the resolution language, recital structure, authorization language, and any specific conditions or carve-outs. It also notes where the earlier action differs from this appointment, so that those points are updated in the draft.